The proxy and cloudflared together make up the tunnel stack, the two-container deployment that the MCP tunnels quickstart builds. MCP tunnels are a Claude Platform research preview for connecting Claude to a private MCP server. In Docker Compose the two containers are the services `mcp-proxy` and `cloudflared`. The MCP server that Claude calls is outside the stack: the sample `hello-mcp` service has a container of its own and runs alongside the other two.